"I just want to say which traffic I mean and whether it gets through," says Hana, who administers Claude for a design studio and is writing her first network rule. The request body of Create Bundle Domain, the beta Claude API endpoint that adds a rule to a Claude Tag Bundle, has that same two-part shape. The `match` parameter picks the requests: `hosts` lists the hosts, while `methods`, `path_patterns` and `ports` are optional. The `action` parameter decides their fate. `{"type": "allow"}` lets them pass, and `{"type": "block"}` refuses them.

```bash
curl https://api.anthropic.com/v1/organizations/claude_tag/bundles/$BUNDLE_ID/domains \
    -H 'Content-Type: application/json' \
    -H 'anthropic-version: 2026-10-21' \
    -H 'anthropic-beta: experimental-claude-tag-2026-10-21' \
    -H "Authorization: Bearer $ANTHROPIC_API_KEY" \
    -d '{"action": {"type": "allow"}, "match": {"hosts": ["example.com"]}}'
```

To shut a host out, Hana changes `allow` to `block`. The stored rule is called a Bundle Domain.